A build engineer named Tomás looks after a repository that mixes several languages. Among its shell scripts and configuration files are a handful of files such as `setup.lua` and `helpers.lua`. Before he adds a language plugin to Claude Code for his team, he needs to know which of these files it would cover.

For the lua-lsp plugin, the answer is one extension: `.lua`. The plugin is a Lua language server for Claude Code, kept at `plugins/lua-lsp` in Anthropic's anthropics/claude-plugins-official repository on GitHub, and it provides code intelligence and diagnostics. Its README lists `.lua` alone under "Supported Extensions." Tomás can therefore tell the team that `setup.lua` and `helpers.lua` match what lua-lsp supports, while the shell scripts and the other file types do not appear on its list.